A freight-forwarding firm runs its staff on Claude Enterprise, and an engineer there is writing a small service that adds new hires and collects activity records for an internal timeline. She already holds the key that the firm's quoting tool uses to send messages to Claude and wonders whether it will do.

That one is a Developer API key, which works with the APIs that call Claude, such as Messages and Files. Managing the organization is a different job. In a Claude Enterprise organization, the Admin API and the Compliance API both take an Enterprise Admin API key, as does every other API listed on the Enterprise Admin API key scopes page. The key reaches what its scopes allow, so she lists the scopes both jobs need and has the key created in claude.ai. It can't call Claude, so the quoting tool keeps its Developer API key.